A knowledge worker who spends the day carrying information from files to apps to other tools may want to hand part of that load to Claude. When the job has multiple steps, such as a piece of research, a document to produce, or a task in the browser, the product that fits this kind of delegation is Claude Cowork.